**Finding `the self-hosted agent proxy at` on a runner VM**

After you stop Claude Code's self-hosted Agent Proxy (public beta) as a test and a session fails to start, you look for the phrase `the self-hosted agent proxy at` in the session's error or the runner's log. On the runner's VM, the last five minutes of log lines are the place to search. This command filters them from the `claude-runner` unit with `journalctl`:

```bash
sudo journalctl -u claude-runner --since '5 minutes ago' | grep 'the self-hosted agent proxy at'
```